A research assistant built on the Claude API will sometimes get a question that its material cannot settle. The developer wants to avoid a hallucination, meaning an unsupported statement offered as fact. One way to lower that risk is to make "I am not sure" an acceptable answer for Claude to give. Among the techniques for reducing hallucinations on Claude Platform, this one is known as allowing uncertainty.